**Q: My teammate loves caps, triple exclamation marks and emoji in every draft. What would the brand-review skill from Anthropic's Marketing plugin say about that?**

Most of it conflicts with the skill's guidance on punctuation and emphasis. Exclamation marks get limited use and never more than one, so triples are out. ALL CAPS should be avoided, with bold used for emphasis instead. Ellipses should also be avoided in most professional contexts.

Emoji depend on the channel. The skill advises minimal or no emoji in professional channels and allows them on social channels where appropriate.